**Incident review (hypothetical): Offline access switched off**

*Background.* A company bills its customers' Claude API usage through Linked billing, part of the Claude Platform OAuth beta. After moving all customer traffic onto each customer's own OAuth access token, it enabled **Disable operator-only tokenless authentication**, known in the API as `disable_operator_only_auth`. The goal was that only a customer's own token could bill them, so a bug naming the wrong user profile could not charge the wrong customer.

*Rollout.* An engineer opened the app's **Client authentication** tab in the Claude Console, turned the switch on under the operator service account, and confirmed in the dialog box. The Console's check covers three things only: `billing:attribution`, `offline_access` and a default workspace. The team had separately verified that it stored a refresh token for every linked customer and that requests with the access tokens succeeded.

*What happened.* Weeks later an administrator turned off **Offline access**. Refreshes stopped, and customers' requests failed one after another as their access tokens expired. Clearing the default workspace would have produced the same outcome.

*What still worked.* The operator service account could manage user profiles and send the requests that the company pays for itself.

*Findings.*

* With the setting on, every customer's requests depend on refreshes, so any change that halts them affects all customers.
* A lost refresh token is the single-customer version of this failure: that customer cannot be billed until they link again.
* The setting is reversible. Turning the same switch off restores the default, in which the service account can bill linked customers without their tokens.